Text from a backup model can arrive in the same Python loop that was reading the first Claude model's stream. The app iterates `stream.text_stream` normally and learns who answered from `stream.get_final_message().model`. It must also inspect the stop reason, since certain refusals go unretried during streaming.

```python
with (
    state,
    client.beta.messages.stream(
        model="claude-opus-5-5",
        max_tokens=1024,
        messages=[{"role": "user", "content": "Explain input validation."}],
    ) as stream,
):
    for text in stream.text_stream:
        print(text, end="", flush=True)
    print(stream.get_final_message().model)
```

Here `state` is a `BetaFallbackState` and `client` carries `BetaRefusalFallbackMiddleware`. That middleware, which appends the fallback model's events to the open stream, is client-side fallback (beta).